Only a tiny percentage of the drugs in research and development get through every stage and arrive on the market. That observation opened an argument that AI can keep researchers from spending a huge amount of lab time on ideas that lead nowhere, by doing a better job of screening hypotheses. The argument also held that AI can bring together many data sets in previously impossible ways. Both points were made by Sarah Kummerfeld of the Garvan Institute of Medical Research, in a Q&A with Anthropic on Garvan's use of Claude.